**Seeing whether a session's branch is out of date**

*Question:* When I follow a Claude Code cloud session from the web, can I tell if its branch has fallen behind, or if a teammate added commits to the pull request?

*Answer:* Both are visible from Claude Code 2.1.348 onward. That release, dated December 15, 2026, improved Remote Control and cloud sessions on desktop and web with two pieces of information. The sessions were changed to show how far the branch is behind its base, and to show when the branch's pull request has new commits to pull. You get the same information in a Remote Control session as in a cloud session, on desktop or on the web.